A food-delivery company issues its own certificates, and the authority behind its tunnel is nearing expiry. The on-call engineer is drafting a late-night maintenance window to swap it out.

An outage can be avoided. With MCP tunnels on Claude Platform (research preview), a tunnel can hold up to two active CA certificates at a time, which allows zero-downtime rotation. The replacement CA can be active alongside the old one while the engineer moves the proxy to a server certificate signed by the new CA. The upload goes to this endpoint:

```
POST /v1/tunnels/{tunnel_id}/certificates
Authorization: Bearer <token>
anthropic-version: 2026-10-21
anthropic-beta: mcp-tunnels-2026-06-22
```

The token comes from Workload Identity Federation and needs the `workspace:manage_tunnels` scope. Two is the ceiling, so the plan should account for how many CAs are already active on that tunnel.